# Self-test: identify the Claude Compliance API integration

Security and compliance vendors build on the Claude Compliance API, available to Claude Enterprise plans and Claude Platform customers, so that teams can monitor Claude from their existing tools. Name the vendor for each description before reading the answer.

**1. A team wants to ask security questions in ordinary language and have shared data classified automatically.**

Answer: Eon. It delivers AI governance for Claude through natural-language security queries and automated data classification, which help enterprises retain visibility and control over the sensitive data shared with AI tools.

**2. This product ships ready-to-use templates and aligns its compliance reporting with frameworks such as EU AI Act, AIDA, PCI, SOX, HIPAA, GDPR and CPRA.**

Answer: IBM Guardium. Customizable policies and continuous audit workflows are also part of it. Guardium helps organizations monitor data access and usage by agentic AI systems and helps ensure that autonomous activities stay within approved security boundaries.

**3. An analyst needs conversation topics plus tool, model and skill usage for every Claude session, including autonomous ones.**

Answer: Island. It covers both user-driven and autonomous sessions. Its detection of sensitive-data exposure and policy violations is continuously enriched and supports posture assessment and anomaly detection.

**4. Will any of these vendors obtain prompts and model responses from a Claude Platform organization through the Compliance API?**

Answer: No. For the Claude Platform, the API provides activity feed events, such as member and workspace changes, API key creation and file downloads. Conversation content is available for Claude Enterprise.